Resources, Prompts and Tools are the three features that a Model Context Protocol (MCP) server can offer to clients, the connectors inside a host LLM application. Resources are context and data for the user or the AI model to use. Prompts are templated messages and workflows for users. Tools are functions for the AI model to execute. A server offers any of the three.